Logging code for a service that calls Claude on behalf of several organizations may record which organization each request's API key is tied to. On February 10, 2025, that ID started appearing in a header on every Claude API response. The header to read is named:

```
anthropic-organization-id
```